**`office_metrics` on an `office_agent` row**

`office_metrics` is the object in a Get Connector Usage row (`GET /v1/organizations/analytics/connectors`, a beta Claude API endpoint for Claude Enterprise organizations, `read:analytics` scope) that breaks Office Agent activity out by Office product. When results are grouped by `product`, a row whose `product` is `office_agent` keeps its per-surface breakdown there, under four entries:

```json
"office_metrics": {
  "excel": { "distinct_session_connector_used_count": 0 },
  "outlook": { "distinct_session_connector_used_count": 0 },
  "powerpoint": { "distinct_session_connector_used_count": 0 },
  "word": { "distinct_session_connector_used_count": 0 }
}
```